**Go dev here. Which Claude models hard-fail on stale thinking blocks, and what's the override called in my SDK?**

Five models answer with a 400 error when a request fails the prefix check and you haven't chosen a behavior: Claude Fable 5.2, Claude Mythos 5.2, Claude Mythos 5.1, Claude Opus 5.6, and Claude Sonnet 5.6. The prefix check tests whether `system`, `tools`, and earlier messages still match what preceded each thinking block. Message Batches API items are an exception and get no error.

The override is `thinking.block_binding.prefix_mismatch_behavior`, which the beta header `thinking-binding-controls-2026-08-01` adds. In the Go SDK it's spelled `PrefixMismatchBehavior`, the same as in C#. The Java and PHP SDKs spell it `prefixMismatchBehavior`. It accepts `"error"` or `"drop_block"`.